**Q: Is it true my srt-proxy decider never even sees `TRACE` requests? And what is `too_many_tunnels`?**

It is true. srt-proxy, the standalone HTTP proxy of Anthropic's Sandbox Runtime, answers a `TRACE` or `TRACK` request with 405 and `X-Deny-Reason: method_refused`. The decider, the separate process that normally rules on each request, is not asked. This holds on plain HTTP and inside a terminated tunnel, meaning a CONNECT tunnel whose TLS the proxy decrypts.

`too_many_tunnels` is a separate refusal about capacity. The proxy answers 503 with that code when more TLS-terminated tunnels than the limit are open. The limit is fixed in srt-proxy at 256 tunnels at once.